**Supplying a missing dependency for a Claude Code plugin**

A Claude Code plugin may need another plugin that you don't have. Running `claude plugin install <dep>@<marketplace>` in your shell supplies it, and uninstalling the plugin that needs it is the alternative. When the catalog holding the dependency (its marketplace) hasn't been registered, add that marketplace first; running `/reload-plugins` in the session afterward installs the dependency, provided it can be resolved. The error that calls for these steps is `Dependency "<dep>" is not installed`.